Marcus manages a data platform group and isn't sure what details he must supply before asking Claude Code to help plan a team event. With the Champion Kit plugin, he can supply none. He types a command with nothing after it:

```
/champion-kit:hackathon
```

The command states in one line what it will make, looks at his repo for sensible defaults, and asks a few questions one at a time, offering a short list where there are a few clear choices. Saying "go" takes the defaults. If Marcus already knows some answers, he adds them after the command, and it asks only for what's missing.

Accepting defaults doesn't approve everything. Reading git history, issues, chat or session transcripts, creating a calendar event, and writing any file each still wait for his own yes.